**Total beginner question: why would an API make me send a dated string to use a feature like dreaming?**

Those dated strings are beta headers. On the Claude API, a beta header lets you reach experimental features and new model capabilities before they become part of the standard API. Dreams in Claude Managed Agents are at that early stage: they're a research preview in which Claude reviews past sessions and curates an agent's memory store. Two headers are listed as required, `managed-agents-2026-04-01` and `dreaming-2026-04-21`. The second is the one dream endpoints demand, and the first does not grant access to dreams by itself. If you use the SDK, it attaches the right one to each call.